A team deciding whether to put Claude Platform OAuth into a production system has a warning to weigh first: it might not be suitable for production use. Requests that work today could need edits later, because endpoints, parameters, and behavior are open to change. The legal footing is the team's agreement with Anthropic, such as the Commercial Terms of Service, together with the Service Specific Terms. All of this follows from its classification as prerelease software, which Anthropic calls a Beta Service.